An upgrade of the Claude apps gateway to v2.1.354 or later can be followed by an exit at startup showing `SSLV3_ALERT_ILLEGAL_PARAMETER`, `outgoing request timed out after 3500ms`, or `Client network socket disconnected before secure TLS connection was established`. These versions use a P-384 key exchange for the TLS connections they open, where earlier ones used X25519, and a server or proxy is closing or ignoring the connections. Restoring X25519 takes one environment variable on the gateway, `CLAUDE_GATEWAY_KEY_EXCHANGES`, with this value:

```
CLAUDE_GATEWAY_KEY_EXCHANGES=X25519MLKEM768:X25519:P-256:P-384:MLKEM1024
```